Keep-alive caching is the usual recommendation for Claude Fable 5.2, Claude Fable 5.1, Claude Mythos 5.2 and Claude Mythos 5.1 when requests that share a prompt prefix start 5 to 60 minutes apart. The entry stays on the default 5-minute TTL (time-to-live), and an idle-time request refreshes it before expiry. Cache reads on these models cost 0.025x base input price, so each refresh is nearly free, while a miss is much more expensive relative to a hit. The 1-hour TTL bills its write at 2x and comes out ahead only when pauses regularly approach an hour.